A department head reviewing lesson packages wants each one to state plainly which grade, subject, length and standard it covers. She also asks what other kinds of reusable content the underlying file can hold.

In the `k12-lesson-plan-creation` skill from anthropics/k12-teacher-skills, the answer is the `shared` block of `lesson.json`, a registry of content entered once. It always carries the lesson identity: `grade`, `subject`, `duration`, `standard_code` and `standard_text`. When they apply, it also carries `curriculum`, `prerequisite_standard` and `smps[]`. Beyond those fields, the author registers content under keys of their own choosing, for example a problem as `p1` or a data set as `prices_table`. Such a key's value can be a string, a single block, a list of blocks, or a faceted object with separate versions for each audience:

```
{teacher: …, student: …, stimulus: [blocks]}
```